Claude Science lets Claude run code in three places. Anthropic's cloud is the default: it needs no setup and is best for quick analyses and small datasets. Your own computer is the second option, best for keeping data loaded longer. The third is a server, lab machine, or cluster, which is best for large or long-running jobs.